**Outbound identity federation is on in our AWS account. How do I actually kick off the Enterprise Frontier Safeguards platform application for Amazon Bedrock, and can I finish it tomorrow?**

Start the Enterprise Frontier Safeguards (EFS) platform application with the AWS CLI:

```bash
aws bedrock start-trusted-access-program-account-application \
  --program-identifier anthropic-efs-platform \
  --region us-east-1
```

The response contains an `applicationToken`. Put its value into this link, which opens Anthropic's Verification Portal:

```text
https://portal.anthropic.com/partner-login/aws#applicationToken=<application token>
```

Tomorrow is too late for opening the link, because you have to do so within an hour. Run the command when you're ready to sign in to your Anthropic organization, and treat the completed link as a secret.